`references/video-management.md` is a reference file in the rest-api skill of the Zoom plugin, a partner-built Claude plugin kept in Anthropic's knowledge-work-plugins GitHub repository. The file describes itself as the authoritative endpoint inventory for the Zoom Video Management API. It mirrors the official Zoom API Hub OpenAPI document for that product area and gives each operation's HTTP method, path, summary and operation ID. Its full path in the repository is `partner-built/zoom-plugin/skills/rest-api/references/video-management.md`.